In the test suite of a fleet-maintenance tool, one case sends a made-up API key ID to the spend report and expects an error. It passed against the legacy Usage and Cost API, which rejected unknown API key and workspace IDs. After the move to the Usage and Cost Analytics API (beta), the test fails, because the request succeeds.

The new API treats an unrecognized filter value as matching nothing. That holds for an unknown API key ID, an unknown workspace ID, and a typo in a `models[]` name. An empty result can therefore mean either no usage or a bad filter. The tool can check IDs beforehand through the List API Keys and List Workspaces endpoints or in the Claude Console.

While editing the filter code, the team should catch two more details. Each filter list holds up to 100 values, and `context_window[]` is now spelled `context_windows[]`.